**Example chaining workflow: a social media video tool**

A chaining workflow breaks a complex task into sequential steps. For a social media marketing tool that creates and posts videos automatically, built with the Claude API, the chain can run in this order:

1. Find related trending topics on Twitter.
2. Select the most interesting topic (Claude).
3. Research the topic (Claude).
4. Write a script for a short format video (Claude).
5. Create the video with an AI avatar and text-to-speech.
6. Post the video to social media.

Claude handles steps 2 through 4, each as its own task.